**Welcome note to a new teammate: the effort script you will inherit**

Hi Tomás,

One of your first jobs is running our effort comparison, so here is the background. In the Claude API, effort controls how many tokens Claude spends on a response, and you set it through the `effort` key in `output_config`. Our script follows Anthropic's example for the Python SDK:

```python
import time
import anthropic

client = anthropic.Anthropic()

prompt = (
    "A team of 6 engineers runs a monolith with 40 deploys a "
    "week. Should they split it into microservices? Give a "
    "recommendation in under 200 words."
)

for effort in ("low", "medium", "high", "xhigh", "max"):
    started = time.monotonic()
    response = client.messages.create(
        model="claude-opus-5-6",
        max_tokens=16000,
        output_config={"effort": effort},
        messages=[{"role": "user", "content": prompt}],
    )
    seconds = time.monotonic() - started
    details = response.usage.output_tokens_details
    thinking = details.thinking_tokens if details else 0
    output = response.usage.output_tokens
    print(f"{effort}: {output} output, {thinking} thinking, {seconds:.1f}s")
```

Please leave three things identical across the five requests: the model `claude-opus-5-6`, the prompt, and `max_tokens=16000`. Only `effort` moves from one call to the next. If the model you are testing lacks `xhigh` or `max`, delete that level from the tuple first.

The clock starts just before each call and is read just after it, so `seconds` covers a single request. Each pass then prints one line with output tokens, thinking tokens and time.

You may wonder about `if details else 0`. The thinking count lives one level down, at `response.usage.output_tokens_details.thinking_tokens`. The script looks at `output_tokens_details` before reading from it and records zero thinking when it is empty. The output count is simpler and comes straight from `response.usage.output_tokens`.